A restaurant owner hiring a kitchen manager has three filters in mind: what applicants earned before, whether an old arrest turns up, and whether they seem like they'd get along with the team.

The hiring-screener skill in Anthropic's small-business plugin tells Claude to keep all three out of the score. Its fair-screening reference explains each one. Current or prior salary perpetuates existing pay gaps, and asking about it is unlawful in many states. Arrest records, and convictions unrelated to the role, are heavily regulated, so the owner's counsel handles them and the skill does not. "Culture fit," "vibe" and "seems like one of us" are, in the reference's words, "Where unexamined preference hides."

The ranking he gets back rests on the skills, experience and requirements in his job post. Any question about records goes to his lawyer; the plugin does not provide legal or HR advice.